Page 1 of an initiation report, as Task 5 of the initiating-coverage skill in Anthropic's anthropics/financial-services repository defines it, has a fixed set of elements. It carries an "INITIATING COVERAGE" header, a thesis-focused title that is not generic, a complete rating box and a stock price chart embedded as Figure 1. A financial summary table is included, with years marked "A" for actual and "E" for estimate. The page also has 3-4 detailed bullets using the ■ character, each made of a bold header plus 3-5 sentences.